Amara's callback page has just received a code after a test user approved her app, but she has no access token yet and doesn't know which patient chart was open. The final steps of the SMART on FHIR EHR launch flow supply both. According to smart-auth.md in the fhir-developer skill of Anthropic's Claude for Healthcare plugin, the authorization server redirects back with `code` and `state`, and the app exchanges the code at the token endpoint:

```
POST https://auth.hospital.org/token
Content-Type: application/x-www-form-urlencoded

grant_type=authorization_code&
code=auth_code_here&
redirect_uri=https://app.example.com/callback&
client_id=my-app
```

The response contains `access_token`, `token_type` (`Bearer`), `expires_in` (3600 in the example) and `scope`. It also carries launch context such as `"patient": "123"` and `"encounter": "456"`, which tells her the chart.